A privacy program manager notices that the person listed for escalations has left the team. He isn't sure which command to look up, so he simply types "update my profile" to Claude.

That phrase is one of the stated triggers for the `customize` skill in the privacy-legal plugin of Anthropic's anthropics/claude-for-legal repository. The skill is meant to be used when the user says "change my [thing]", "update my profile", "edit my playbook" or "customize".

Escalation contacts are one of seven things its description lists as adjustable. The others are risk posture, the DPA (data processing agreement) playbook, privacy policy commitments, PIA (privacy impact assessment) house style, the DSAR (data subject access request) process and matter workspace paths. The manager can also call it directly as `/privacy-legal:customize`.